A Claude account works across multiple devices. On each additional device, the user enters the same email address they use to log in on their usual one. For example, a person who signed up for Claude in a web browser can open that same account in the Claude mobile apps by entering the identical address at login.